**What a timestamp looks like in converted instrument data**

`2024-01-15T10:30:00Z` shows the shape a timestamp takes once laboratory instrument data has been converted: year, month and day, then a `T`, then hours, minutes and seconds, ending here in `Z`. This is ISO 8601 notation. It is the date format used by the Allotrope Simple Model, or ASM, as stated in the schema overview reference of the instrument-data-to-allotrope skill, which belongs to the bio-research plugin in Anthropic's anthropics/knowledge-work-plugins repository.